A commodity buyer wants to see at a glance which replies were incomplete, and whether the vendor behind one patchy reply has been asked to try again. The supplier bid record in the claude-for-manufacturing plugin's supplier-bid contract speaks to both with three required fields.

The `conformance` field is `conforming` or `off_format`, measured against the response format the request package mandated. The `fields_missing` list names every mandated field the supplier did not supply. It is present and empty only for a conforming bid.

The third field needs careful reading. `restatement_requested` is a boolean that becomes true once a restatement request has been drafted for the buyer to send. The contract spells out the limit: "Drafted, not sent". A true value tells the buyer that a draft exists, and it does not show that the vendor has received anything.